Client-side fallback, the Claude SDK middleware that retries refused Messages API requests on your listed models, has the same beta model list on four platforms: the Claude API, Claude Models on Google Cloud (Anthropic managed), Claude Models on Google Cloud (Google managed), and Microsoft Foundry (hosted on Anthropic). The list has twelve models: Claude Fable 5.2, Mythos 5.2, Fable 5.1, Mythos 5.1, Fable 5, Mythos 5, Opus 5.6, Opus 5.5, Opus 5, Sonnet 5.6, Sonnet 5.5, and Haiku 5.5.